**Q: If the model writes code to call my MCP tools, where do the functions it calls come from? Do I hand-write wrappers?**

The host generates them. That is step one of programmatic tool calling in Model Context Protocol (MCP), where model-written code calls tools from a sandbox. The host reads each server's tool definitions and produces typed functions from each tool's arguments and its optional `outputSchema`. In TypeScript:

```typescript
interface LogEntry {
  timestamp: string;
  message: string;
  level: string;
}

function logging_getLogs(input: {
  level: "error" | "warn" | "info";
  since: number;
}): Promise<{ entries: LogEntry[] }> {
  return mcp.callTool<{ entries: LogEntry[] }>("logging_getLogs", input);
}
```

Precise return types such as `LogEntry` are possible when the tool has an `outputSchema`.